**Design note: three controls for administrators in Claude Code 2.1.359**

This note records three behaviors that arrived in Claude Code on January 5, 2027, with version 2.1.359, and the switch that governs each.

*Checking for vanished sources.* A skill, plugin or marketplace can outlast the place it came from. The release added a background check that asks the user whether to keep or delete such an item once its source is no longer available. Two conditions apply: the session is interactive, and auto-update is on. The check makes outside contact, reaching the host of each source, and it can use the user's git login where a repository is private. Its off switch is `CLAUDE_CODE_DISABLE_NONESSENTIAL_TRAFFIC`.

*Counting keys in usage metrics.* Usage metrics gained a count of API keys and private keys: how many of each kind occur in prompts and in what Claude reads. The keys themselves are never included. The stated purpose was to learn how keys could be hidden from Claude without breaking people's work. To opt out, set `DISABLE_TELEMETRY=1`.

*Letting an app supply an MCP server.* When `disableSideloadFlags` is set, an app such as Xcode may still need to start Claude Code with an MCP server. The new managed setting `allowedMcpConfigFlagServers` lets it do so, with a server that the admin has listed.

| Behavior | Control |
|---|---|
| Unavailable-source check | `CLAUDE_CODE_DISABLE_NONESSENTIAL_TRAFFIC` |
| Key counts in usage metrics | `DISABLE_TELEMETRY=1` |
| App-started MCP server under `disableSideloadFlags` | `allowedMcpConfigFlagServers` |